The front desk at a hair salon uses a scheduling agent built on the Claude API. A receptionist asks it to move Thursday's appointments. The agent looks up bookings, reschedules them and sends notices through its tools, but says little about what changed, so she opens the calendar to check.

Claude's latest models are less verbose than previous ones and might skip detailed summaries for efficiency unless prompted otherwise. In practice they can jump from a tool call directly to the next action without a verbal recap. A developer who wants more visibility into the work can add one line to the prompt:

```text
After completing a task that involves tool use, provide a quick summary of the work you've done.
```

Some models differ from these communication defaults, including Claude Opus 5, Claude Fable 5.1 and Claude Fable 5.2, so the prompting guide for the model in use is worth checking.